Making clinical-grade agentic AI a trusted, transformative force across global pharma is the mission one executive says his company shares with Anthropic, and he says their collaboration speeds it up. He described commercial pharma teams as entering an era in which real-time clinical intelligence and AI agents fundamentally change how therapies reach the right patients at the right time. He also rated Anthropic's models as unmatched for reasoning capabilities and safety design. These views, from the Claude healthcare page, are those of Chris Mansi, MD, Viz.ai's CEO and co-founder.